**Only one way in per cloud?**

*My understanding is that AWS federation to the Claude API means EKS and Azure federation means AKS. Correct?*

That leaves out half of the options. Workload Identity Federation, which swaps your provider's JWT for a short-lived Anthropic access token, offers two token sources on each of those platforms.

| Provider | Token options |
|---|---|
| AWS | STS web identity tokens, or EKS projected service-account tokens |
| Microsoft Entra ID | Managed Identity through the Azure Instance Metadata Service (IMDS), or Entra Workload ID on AKS |

EKS and AKS are therefore one of two choices on their platforms. Kubernetes clusters that you run yourself, whether self-managed or on-premise, use projected service-account tokens.